`SubscriptionsAcknowledgedNotificationParams` is the type in the Model Context Protocol (MCP) 2026-07-28 schema that describes the `params` of a `notifications/subscriptions/acknowledged` notification. A server sends that notification to confirm a `subscriptions/listen` subscription. The type has two fields. `notifications` is required and is a `SubscriptionFilter`. `_meta` is optional, has the type `NotificationMetaObject`, and is inherited from `NotificationParams`.

```ts
interface SubscriptionsAcknowledgedNotificationParams {
  _meta?: NotificationMetaObject;
  notifications: SubscriptionFilter;
}
```